**Availability briefing: Claude context editing for an infrastructure review**

This briefing answers four questions about context editing, the Claude Platform feature that selectively clears content from a growing conversation history.

**What is its release status?** It is in beta everywhere that it is offered: the Claude API, Amazon Bedrock, Amazon Bedrock (bedrock-runtime), Claude Platform on AWS, Claude Models on Google Cloud in both the Anthropic managed and Google managed forms, and Microsoft Foundry.

**How does a request opt in?** It sends the beta header `context-management-2025-06-27` and names a strategy. `clear_tool_uses_20250919` selects tool result clearing, and `clear_thinking_20251015` selects thinking block clearing.

**How does it relate to zero data retention (ZDR)?** The feature is ZDR eligible, with restrictions that apply to Covered Models. Both kinds of edit, tool use clearing and thinking clearing, are applied in real time.

**Which model IDs are supported?**

| Family | Model IDs |
| --- | --- |
| Opus | `claude-opus-5-6`, `claude-opus-5-5`, `claude-opus-5`, `claude-opus-4-8`, `claude-opus-4-7`, `claude-opus-4-6`, `claude-opus-4-5-20251101` |
| Sonnet | `claude-sonnet-5-6`, `claude-sonnet-5-5`, `claude-sonnet-5`, `claude-sonnet-4-6` |
| Haiku | `claude-haiku-5-5`, `claude-haiku-4-5-20251001` |
| Fable | `claude-fable-5-2`, `claude-fable-5-1`, `claude-fable-5` |
| Mythos | `claude-mythos-5-2`, `claude-mythos-5-1`, `claude-mythos-5`, `claude-mythos-preview` |

A reviewer can check a planned deployment by finding its platform in the first answer and its model ID in the table. A service that runs `claude-sonnet-5-5` on Microsoft Foundry, for example, matches both lists, and the feature carries beta status there as it does on the Claude API.